**Headers of List Skill Versions**

`anthropic-version`, `anthropic-beta` and `anthropic-workspace-id` are the three header parameters defined for List Skill Versions, the Claude API's beta endpoint `GET /v1/skills/{skill_id}/versions`. All three are optional. `anthropic-version` and `anthropic-workspace-id` each take a string, while `anthropic-beta` takes an array of AnthropicBeta values. A version header looks like this in curl:

```bash
-H 'anthropic-version: 2026-10-21'
```